The Quick Start in the CLAUDE.md file of Claude Cookbooks (anthropics/claude-cookbooks) prepares a local copy of the repository in three stages. It installs dependencies with uv, installs the pre-commit hooks, and then copies the example environment file. After copying, the developer edits `.env` and adds their `ANTHROPIC_API_KEY`.

```bash
# Install dependencies
uv sync --all-extras

# Install pre-commit hooks
uv run pre-commit install

# Set up API key
cp .env.example .env
# Edit .env and add your ANTHROPIC_API_KEY
```